`roles[]` is an optional query parameter of List Invites (`GET /v1/organizations/invites`) in the Claude API's beta organization API. It keeps only invites whose `role` equals one of the supplied values. The parameter can be repeated, and repeated values are OR'ed together. Which values are accepted depends on the organization type. This example, valid for a Console or API organization, returns invites for developers or admins:

```bash
curl -G https://api.anthropic.com/v1/organizations/invites \
    -d 'roles[]=developer' \
    -d 'roles[]=admin' \
    -H 'anthropic-version: 2026-10-21' \
    -H "Authorization: Bearer $ANTHROPIC_API_KEY"
```